**Q: How does `/math-proof:siege` actually run a batch of workers? One at a time?**

No, they run in parallel. In the `/math-proof:siege` skill of the math-proof plugin (anthropics/claude-plugins-official), a batch is called a wave. The orchestrating session launches one worker sub-agent per query file, either `math-proof-worker` or `math-proof-worker-deep` depending on the wave, and it launches them all in one message. Only once every worker has returned does it run the bookkeeping command:

```
SCRIPT answers DIR {Q1} {Q2} …
```

Here `SCRIPT` is the skill's bookkeeping script, `DIR` is the run directory, and each `{Q}` is a query file stem such as `round2_q1`. The skill forbids running the command any earlier, because a worker that is still running is still writing its file.